A case has settled, and the office manager at a three-lawyer firm wants it off the live list while keeping the file readable.

In the litigation-legal plugin of Anthropic's claude-for-legal repository, `/litigation-legal:matter-workspace close <slug>` does this, with the slug being the matter's short name. The `matter-workspace` skill tells Claude to confirm that `matters/<slug>/` exists, append a "Closed" entry with today's date to the matter's event log, `history.md`, and then move the folder:

```
matters/<slug>/ → matters/_archived/<slug>/
```

Closing archives the matter and does not delete it. If the settled case happened to be the active matter, the skill adds a fourth step: the `Active matter:` line in the practice-level CLAUDE.md, the plugin's practice profile, is set to `none — practice-level context only`.